**Our Inference hooks server has handled prompts nicely for a while, and an Owner wants to flip on Check files this week. Anything we should do first?**

Add rules for the file frame, and deploy them before the Owner turns on **Check files**.

In Inference hooks for Claude Enterprise, an AI security server is expected to return an allow verdict whenever a frame's top-level `type` is one it doesn't recognize. That keeps new event types from causing webhook failures. It has a side effect here: if your code has no handling for the file frame, the request Anthropic sends for a checked upload, that frame lands in the unknown branch. Every file is then allowed until you write file rules.